**This deal is complicated, so surely the stakeholder summary can stretch to four or five action items?**

Not under the rules of the stakeholder-summary skill in the commercial-legal plugin of Anthropic's claude-for-legal repository. The checklist holds at most three items, and the skill's reasoning is that "if you want a fourth, the first three aren't tight enough." The one-line close on approval timing can't absorb the overflow either: if it needs a third paragraph, the instruction is to fold that material into the checklist so the close doesn't grow into a fourth block. The whole summary stays under 200 words. According to the skill, writing more means including detail the stakeholder doesn't need, since they have the review memo for that.